**Q: Can't I just total the Results column in my ad export to see how all my campaigns did together?**

Not safely. The ad-manager skill in Anthropic's Small Business plugin flags this as a trap in real ad platform exports: `Results` can mean different things per campaign. One row's result may be a lead form while another row's is a page view, so adding them mixes unlike things. The skill tells Claude to check the `Result type` column if the export has one. If that column does not exist, Claude is instructed to say that the results are not comparable across campaigns rather than summing them into one total.